# How to add a workspace to a telemetry destination with curl on the Claude API

A telemetry destination receives spans from workspaces, and its workspace list determines which ones it covers. These steps put a single workspace on that list through the Claude API at `api.anthropic.com`.

**1. Collect the two IDs.** Both are string path parameters. `destination_id` is the ID of the destination and has the form `tdst_...`. `workspace_id` is the ID of the workspace being added and has the form `wrkspc_...`. Store them in `DESTINATION_ID` and `WORKSPACE_ID`.

**2. Send an empty POST.** The URL carries both IDs and the request has no body, which is what `Content-Length: 0` declares. The `anthropic-version` header is optional.

```bash
curl https://api.anthropic.com/v1/organizations/telemetry_destinations/$DESTINATION_ID/workspaces/$WORKSPACE_ID \
    -X POST \
    -H 'Content-Length: 0' \
    -H 'anthropic-version: 2026-10-21' \
    -H "Authorization: Bearer $ANTHROPIC_API_KEY"
```

**3. Read the response.** A 200 response contains a `TelemetryDestinationWorkspace` object, shown here with placeholder values:

```json
{
  "created_at": "2019-12-27T18:11:19.117Z",
  "telemetry_destination_id": "telemetry_destination_id",
  "type": "telemetry_destination_workspace",
  "workspace_id": "workspace_id"
}
```

The `type` field is `"telemetry_destination_workspace"`. `created_at` is a date-time that records when the workspace joined the list. `telemetry_destination_id` holds the `tdst_...` ID and `workspace_id` holds the `wrkspc_...` ID.

**4. Repeat the request if you are unsure that it went through.** When the workspace is already on the destination's list, the call alters nothing and hands back the entry that exists.